**Q: Duplicating and deleting slides in an unpacked deck: what does Anthropic's `pptx` skill provide?**

The `pptx` skill in anthropics/skills has one script for copying and one for cleanup:

```
python scripts/add_slide.py unpacked/ slide2.xml [--after slideN.xml]
python scripts/clean.py unpacked/
```

`add_slide.py` duplicates a slide, or a `slideLayoutN.xml` layout file, and handles all the package bookkeeping. It also accepts a `.pptx` file directly when you add `-o out.pptx`.

`clean.py` deletes slides, media and rels (relationship files) that are no longer referenced. Order matters for this one: the skill says to run it only after `<p:sldIdLst>`, the presentation's list of slide ids, is final.